A vague failure stops the developer of a carpool-matching service. She chose her Amazon S3 bucket, saved the workspace, and read that Anthropic can't check the bucket's setup. She is about to open the AWS console and hunt for a broken permission.

Her workspace uses customer-owned storage in Enterprise Frontier Safeguards (EFS), a Claude Platform beta that keeps Sealed Safety Data in a bucket in your own cloud account. For this message, and for an error saying only that workspace settings failed to update, the first step happens in the Claude Console. She checks that the bucket is still selected under both **Sealed Safety Data storage** and **Safety Case and Transcript storage**, then saves again. If the same error comes back, she contacts her Anthropic account team.